**We're migrating from Claude Opus 5.5 to Claude Opus 5.6 and running both in fast mode for a while. Does the newer model start with a fresh fast mode allowance?**

No. On platforms where both models have fast mode, Claude Opus 5.6 and Claude Opus 5.5 share a single fast mode rate limit on the Claude API. Every `speed: "fast"` request counts against that one limit, whichever of the two models it targets.

During the overlap, size your traffic by the combined fast mode load on Claude Opus 5.5 and Claude Opus 5.6. If the total exceeds the shared limit, the API returns a 429 error with a `retry-after` header. The shared fast mode limit is separate from your standard rate limits.